No response field tells a Claude Enterprise reviewer whether text was removed from between tags that Anthropic added to a message. The Compliance API remote session transcript can omit that text partly or entirely, and the surrounding tags remain in either case. Tagged text that is present may thus be incomplete. When nothing sits between the tags, the result is an empty pair like `<system-note></system-note>`, though seeing one does not establish that text was left out.